A library's systems technician built a catalogue search tool for Claude. Its fields have types but no explanations, so nothing tells Claude that quoted phrases work or what happens when an optional field is left out.

The `build-mcp-server` skill's tool-design reference, in the `mcp-server-dev` plugin, says to describe every MCP tool parameter with `.describe()`, because that text shows up in the schema Claude sees. Optional parameters should carry a hint too, as in `.optional().describe("Defaults to the caller's workspace")`. The reference's example looks like this:

```typescript
{
  query: z.string().describe("Keywords to search for. Supports quoted phrases."),
  status: z.enum(["open", "closed", "all"]).default("open")
    .describe("Filter by status. Use 'all' to include closed items."),
  limit: z.number().int().min(1).max(50).default(10)
    .describe("Max results. Hard cap at 50."),
}
```

The technician adds a similar sentence to each of her fields, including what every optional one defaults to.